Enterprise-Managed Authorization, the Model Context Protocol (MCP) extension for centralized access control, enforces policy at the identity provider (IdP). Before issuing tokens, the IdP evaluates access policies: group membership, role assignments and conditional access rules. An employee who lacks authorization receives an appropriate error. The MCP client never receives a token for a server the employee is not authorized to use.